A spreadsheet-cleanup agent on Claude Haiku 5.5 has two things to pass along after a tool finishes: a comment the analyst just typed, and the app's own reminder that few steps remain. The developer concatenates both into one string.

On Claude Haiku 5.5 and Claude Sonnet 5.5, a notice from the harness (the code that runs the agent loop) and the user's words should never share a block. The analyst's comment goes in a `text` block after the last `tool_result` in the `user` message. The reminder goes in a separate mid-conversation system message, one with `role: "system"`, placed after that `user` message.

Both forms only append to the conversation. The preserved-thinking check, which tests whether the history before a replayed `thinking` block is unchanged, is unaffected by the choice. On Claude Sonnet 5.5, reminders should also not follow every tool result.